Suppose Cowork (local mode) tasks in Claude Desktop need a package registry or another host beyond `anthropic.com` and `claude.com`. An Owner goes to **Organization settings > Capabilities**, turns on **Allow network egress** under **Code execution**, picks a preset list under **Domain allowlist**, and enters each needed domain under **Additional allowed domains**. Claude Enterprise organizations with the HIPAA configuration applied can't choose **All domains**, so they need one of the other presets.